A finance partner for a materials science group has to explain at what moment a scientist's conversation with Claude starts being attributed to the research product instead of ordinary chat. Her guess is that it happens as soon as the add-on is switched on.

The trigger is actual use within a reply. Once Claude uses one of the Claude Science plugin's tools or skills in a chat, the rest of that reply counts as Claude Science spend. Replies that don't use the plugin count as Chat or Cowork spend. Two exceptions apply even when the plugin is used: plugin use in organizations with restrictions such as HIPAA or customer-managed encryption keys, and plugin use before December 18, 2026, both count as Chat or Cowork spend. She can view the figure in Analytics by selecting Claude Science in the Overview tab's product filter.